ADB (Android Debug Bridge) device setup is a step in the Zoom plugin's Flutter setup guide for Video SDK apps, which recommends a physical Android phone and says to run on one when emulator startup is unstable. The phone is paired using values from Wireless debugging, connected through the mDNS connect port, and then shown in the device list.

```bash
# pairing (from Wireless debugging)
adb pair <ip:pair-port> <pair-code>

# connect (from mDNS connect port)
adb connect <ip:connect-port>
adb devices -l
```